**Q: We completed Claude for Government tenant setup a while ago, and today the "Resume setup" banner is back. I thought setup was a one-time thing. Why would it return?**

The tenant setup wizard reads the live state of your tenant, so finishing it once doesn't dismiss the banner permanently. If something changes later, the **Resume setup** banner reappears on the tenant admin pages and stays until the readiness checklist is satisfied again. Removing your only routing rule, the kind of rule that decides which organization a person lands in at sign-in, is one change that brings it back. Use the banner's button to open the wizard, then look at the live readiness checklist on the **Finish** step to see what needs fixing.